Translators using a subtitle tool want a glossary of the slang in each film script, with every term paired with its meaning. Nobody can say beforehand which terms a script will contain, so the developer can't write them out as field names.

Structured outputs on the Claude API keep Claude's response within a JSON Schema, and since `additionalProperties` must be `false`, Claude returns only keys listed ahead of time. An open-ended map therefore won't work. For keys that aren't known in advance, the shape to use is an array whose items each carry a `key` and a `value`:

```json
{
  "type": "array",
  "items": {
    "type": "object",
    "properties": {
      "key": { "type": "string" },
      "value": { "type": "string" }
    },
    "required": ["key", "value"],
    "additionalProperties": false
  }
}
```

Each slang term goes in `key` and its meaning in `value`, and the tool builds its own lookup table from the array.